**Q: Plain-English questions into database queries with Claude: is there a guide, and how does it check the queries?**

The guide is "Text-to-SQL with Claude", in the `capabilities` directory of the Claude Cookbooks repository, anthropics/claude-cookbooks. It covers how to generate complex SQL queries from natural language using prompting techniques, self-improvement, and retrieval-augmented generation (RAG). On checking, the guide explores how to evaluate and improve the accuracy of the generated SQL. Its evals, meaning evaluation tests run on the generated queries, test for syntax, data correctness, row count, and more, so the checks extend to the data a query returns as well as whether it is well formed.